When a plugin in a validated marketplace draws warnings, the report groups them under that plugin's `name` in a `warnings` array. The `message` of each one tells the reader its subject (what would be omitted and the reason, for instance) and any action to take. The kind of warning is identified by a stable `error_code`, whose set of values may expand. These entries make up `plugin_warnings`, returned by Validate Plugin Marketplace Archive in the Plugins API for Claude Enterprise organizations, other than those with HIPAA readiness enabled.